The skyline-development skill, the version-control skill and the debugging skill are among the Claude Code skills that Brendan MacLean uses most. MacLean is principal developer of Skyline, open source protein analysis software at the University of Washington's MacCoss Lab, and skills are an open format for giving agents capabilities and expertise. The three cover project orientation, commit and PR conventions, and root cause analysis respectively.